**Running Claude Code cloud sessions on your organization's infrastructure**

An organization can run Claude Code cloud sessions on infrastructure of its own in place of an Anthropic-hosted environment. People still start sessions from the usual places, including claude.ai/code, the Desktop app, the Claude mobile app, and `claude --cloud`, because each of those surfaces can route to the organization's infrastructure. Claude Code calls this option a self-hosted environment.